Helena by Enrich Labs handles social media posts for five networks, according to its listing in the Claude marketplace: Instagram, TikTok, LinkedIn, X and Facebook. The plugin connects Claude to Helena, an autonomous AI marketing agent, and for social media that agent performs three actions. It drafts posts, it schedules them, and it publishes them.